# Division of labor in Claude's browser use tool

Two parties share the work when Claude operates a browser through the Messages API. Claude decides which action comes next, and your application carries it out in a browser that it runs itself. Nothing executes on Anthropic's side, and the tool isn't currently available in Claude Managed Agents.

**What the application supplies first.** The opening request lists an entry of type `browser_toolset_20260801` in `tools`, alone or next to other tools. It also needs a user message whose task involves webpages. "Open example.com/docs and tell me how to get started." is a suitable one.

**What Claude sends back.** The toolset is a bundle of member tools such as `navigate`, `read_page` and `screenshot`. A response that asks for browser work has `stop_reason` set to `tool_use` and contains blocks like this one from `claude-opus-5-6`:

```json
{
  "type": "tool_use",
  "id": "toolu_01UvHU5cDyTZ2vXKf5wCkPqR",
  "name": "read_page",
  "toolset_name": "browser",
  "input": { "filter": "interactive" }
}
```

The member is identified by `name`, and `toolset_name` is `"browser"`. No `action` field appears in `input`, which carries the parameters of that one member and nothing more.

**What the executor does.** The executor is the part of your application that drives the browser and produces tool results. It performs the requested calls, and the application sends the outcomes back in the next request.

**How the cycle ends.** Claude reads what came back, which may be page text, an accessibility tree, a screenshot or tab state. If that isn't enough, it issues more member calls and the executor goes to work again. Once it has what it needs, it replies to the user in text. This repetition is the agent loop, and it lives in your application.

Pages are untrusted input, and actions on live sites can have real effects.